**Planning Claude Code seats for peak periods**

Making sure seat allocation is adequate during peak periods depends on seeing how Claude Code activity changes from day to day. The same daily picture of active users and sessions also helps an organization understand when its team works with Claude Code most effectively. In Claude Code usage analytics, that picture is the Activity trends metric. Organizations on Team or Enterprise plans and Claude Console users with an eligible role can view the analytics, while individual Pro, Max and Ultra plans cannot at this time.